**Q: I don't have an Intuit Accountant Suite account. I'm guessing I can still sign up for free to get going with the Claude plugin?**

Your guess matches what the Intuit Accountant Suite listing in the Claude marketplace says. It addresses this case directly: "Don't have an Intuit Accountant Suite account? Create a free account to get started." So a person without an account is told to begin by creating a free one. The plugin itself brings client books and firm permissions into Claude. One thing to check first is whether it is the right product for you, because the same listing tells people running a small business to use Intuit QuickBooks instead.